`defer_loading: true` together with a `tool_addition` block (beta `mid-conversation-tool-changes-2026-07-01`) adds a file-reading tool to a running Claude conversation, where plainly adding it to `tools` would be an edit. Append the tool with the flag and announce it with the block. A non-deferred tool must already exist in `tools`. If none does, move the untrusted file's text, delete all earlier `thinking` and `redacted_thinking` blocks, and add a regular tool in the same request.

```
defer_loading: true
```